`anthropic-version: 2026-10-21` is the header that puts a direct HTTP caller, such as a cURL command, on Claude API version `2026-10-21`. An integration built on an Anthropic SDK takes a different route and upgrades the SDK. Each SDK sends requests with the API version that was current at the release of its major version, so the installed major version decides. On Amazon Bedrock, models numbered 4.6 or lower don't support `2026-10-21`, and calls to them keep today's version.